**`from_plugin_version_id` and `to_plugin_version_id`**

`to_plugin_version_id` and `from_plugin_version_id` describe the two sides of a `claude_plugin_served_version_updated` activity, the record of an update to a plugin's served version in Anthropic's Compliance API (`GET /v1/compliance/activities`). `to_plugin_version_id` is a string naming the served version after the update. `from_plugin_version_id`, an optional string or null, names the served version before it. When the update kept the served version, both fields hold the same ID. If the plugin had no served version beforehand, `from_plugin_version_id` is unset.